Leila is extending an internal PHP dashboard so that it shows, sets and withdraws the attestations recorded on each user's profile. Her other beta calls work without extra settings, and she assumed that this one would too.

The field is `policy_attestations` on the beta user profiles resource, added in Anthropic PHP SDK version 1.18.0 (2026-12-07). In that version the resource sent no beta value by default, and reading or writing `policy_attestations` required passing the beta value `platform-efs-attestation-2026-11-05`. Leila has to pass it on both the reads and the writes.

Each value in `policy_attestations` is an object, and setting a value to null withdraws it. The eligibility list methods (list, retrieve and download) behaved differently: they sent `platform-efs-attestation-2026-11-05` themselves, so her calls to them need no added beta value.